A school librarian is choosing between buying her daughter a phone built for children and restricting an iPhone, and her father needs something simpler too. She wants the options weighed side by side. The Tinyphone plugin in the Claude marketplace, which keeps only chosen apps on a kid's or a parent's iPhone, includes a skill for this called `tinyphone-compare`. According to the listing, it compares Tinyphone with Screen Time and Assistive Access, and with three kinds of devices. The kid phones are Gabb, Bark Phone, Pinwheel and Troomi. For an older parent, the comparison is with Jitterbug. The dumb phones are Light Phone, Wisephone and Punkt. For her daughter the kid phones are the relevant group, and for her father it is Jitterbug.